**Q: Could someone give me a curl one-off to archive a memory store on the Claude API? Not sure what to put in the JSON body.**

No body is needed. Send an empty POST to the store's `/archive` path, with the store ID (`memstore_...`) in `$MEMORY_STORE_ID` and your key in `$ANTHROPIC_API_KEY`:

```bash
curl https://api.anthropic.com/v1/memory_stores/$MEMORY_STORE_ID/archive \
    -X POST \
    -H 'Content-Length: 0' \
    -H 'anthropic-version: 2026-10-21' \
    -H 'anthropic-beta: agent-memory-2026-07-22' \
    -H "Authorization: Bearer $ANTHROPIC_API_KEY"
```

The `Content-Length: 0` header declares the empty body, and the `anthropic-beta` header names the beta for agent memory. Double-check the ID first: this request archives the memory store, a container for agent memories, and you can't undo it.